A medical writer drafting a cardiology trial protocol assumes that, because nobody plans to analyze DNA, she can leave the subject out entirely. The FDA/NIH clinical protocol template in Anthropic's clinical-trial-protocol skill (anthropics/healthcare repository) asks for a sentence either way. Section 10.1.4, "Future Use of Stored Specimens and Data", instructs: "Include a statement that genetic testing will or will not be performed." Her draft therefore needs an explicit line saying that genetic testing will not be performed.

She also wants to know where else the template deals with later use of study records. Section 10.1.4 points to two places for further information on that subject: Section 10.1.3, "Confidentiality and Privacy", and Section 10.1.9, "Data Handling and Record Keeping". She can read those two alongside Section 10.1.4 while drafting.